**If a bucket or key breaks under EFS, how many of my customers feel it?**

I'm mapping failure scenarios for our platform, which serves many customers on Claude Platform with Enterprise Frontier Safeguards (EFS). Does it matter whether the broken bucket or key is ours or a customer's?

**Answer:** It matters a lot for how far the failure spreads. When your platform's own key or bucket fails, every customer whose traffic uses that key or bucket is affected. When the failing key or bucket belongs to a customer, the impact usually stays with that one customer. Treat "usually" literally in your plan: containment to a single customer is the typical outcome for a customer-held EFS bucket or key, not a guarantee.